**Q: I already use auto-fix and `/steward` on my PRs. What would PR Steward add that those don't?**

All three work on failing checks and review comments. The difference is whose identity and whose bill. Auto-fix and the `/steward` command run in your own sessions, act as you, and count against your own usage. PR Steward acts as the Claude GitHub App (https://github.com/apps/claude) and bills your organization. Pick PR Steward when the team wants the work done under the app's identity at the organization's expense. Note that asking to auto-fix a pull request that PR Steward is watching fails. PR Steward is in public beta on Claude Team and Enterprise plans.